**In the Schedule of Activities from the clinical-trial-protocol skill, X---X means the item runs continuously, yes?**

Yes. Anthropic's clinical-trial-protocol skill, in the anthropics/healthcare repository, defines three kinds of marks for the Schedule of Activities, the table in Section 1.3 that lays out procedures against study visits:

- `X` means the procedure is performed.
- `X---X` means the procedure is continuous.
- `^a^`, `^b^` and `^c^` are footnote markers.

The skill applies the continuous mark to the single Concomitant Meds row and to adverse event (AE) assessment in the Safety category. One footnoted item is the chemistry panel in the Laboratory category, which the skill lists with "see footnote".